**Q: Terse version please: which fields make up a custom tool definition on the Claude API, and is there a limit on the name?**

A user-defined tool in the `tools` parameter includes four fields:

- `name` identifies the tool and must match `^[a-zA-Z0-9_-]{1,128}$`. That allows 1 to 128 letters, digits, underscores or hyphens, with no dots or spaces.
- `description` is detailed plain text covering what the tool does, when it should be used and how it behaves.
- `input_schema` is a JSON Schema object that defines the parameters the tool expects.
- `input_examples` is optional, and holds an array of sample input objects that show Claude how to use the tool.

So `track-shipment` passes the name check, while `track shipment` does not.